Deciding whether a paused Claude Managed Agents tool call may proceed is the developer's job. A person can be asked or a rule of your own can be applied, and when nobody is watching the run the answer should be `deny`. The verdict reaches the session through `client.beta.sessions.events.send` in the TypeScript SDK, as a `user.tool_confirmation` event whose `tool_use_id` is the ID of the paused tool event.

```typescript
// Unattended run: refuse the paused call
await client.beta.sessions.events.send(session.id, {
  events: [{ type: "user.tool_confirmation", tool_use_id: event.id, result: "deny" }],
});
```